"Redemption temporarily unavailable" is not a reason to abandon a refusal's credit token. When a Claude retry on another model returns a 529 error with that meaning, the token is kept and the SDK retries on its own. Stepping down to a simpler request, and eventually to one with no token at the normal price, is reserved for a 400 error. In Python code for the fallback credit beta (`fallback-credit-2026-07-01`), the step-down handler should therefore catch only `anthropic.BadRequestError`.